**Q: Every investigation log and memo from the employment-legal plugin starts with a header. Is that text identical for everyone who installs it?**

It isn't. The work-product header differs by user role, as set out under `## Who's using this`. The internal-investigation skill in Anthropic's claude-for-legal repository takes the header from the `## Outputs` section of the plugin's configuration file:

```
~/.claude/plugins/config/claude-for-legal/employment-legal/CLAUDE.md
```

Every file, log, memo and summary that the skill produces opens with that header. The same configuration file serves a second purpose for this skill: Claude reads the escalation table from it, along with any investigation protocols noted there. The skill cautions that the header reflects the intended protection but does not itself establish privilege.